**Q: We want to offer Enterprise Frontier Safeguards to the companies that buy our Claude-based product. What should I work out first?**

Start by classifying each of your offerings as promptable or non-promptable. When you offer Enterprise Frontier Safeguards (EFS) to your own customers, who are called "end customers", most of the requirements depend on that classification. It settles two things for each offering: which end customers you can serve with EFS, and how many user profiles you need. A promptable offering is limited to eligible end customers and generally uses one user profile per end customer. On Claude Platform, a non-promptable offering can serve all of its end customers with EFS, and most of them can share a single user profile.